Kenji, a data engineer at a weather-analytics startup, works with the gcloud command-line tool all day. His team uses Claude on Google Cloud (Anthropic managed), and he wants to see its agents using his gcloud credentials.

The List Agents endpoint of the Managed Agents beta is reachable on Google Cloud (Anthropic managed) through `claude.googleapis.com`. The Google Cloud project and the workspace ID both go in the URL, followed by `/invoke/v1/agents`. The bearer token is an access token that gcloud prints:

```bash
curl https://claude.googleapis.com/v1/projects/$ANTHROPIC_GOOGLE_CLOUD_PROJECT/locations/global/workspaces/$ANTHROPIC_GOOGLE_CLOUD_WORKSPACE_ID/invoke/v1/agents \
    -H 'anthropic-version: 2026-10-21' \
    -H 'anthropic-beta: managed-agents-2026-04-01' \
    -H "Authorization: Bearer $(gcloud auth application-default print-access-token)"
```

Before running it, Kenji sets `ANTHROPIC_GOOGLE_CLOUD_PROJECT` and `ANTHROPIC_GOOGLE_CLOUD_WORKSPACE_ID`. The location segment in this URL is `global`, and this request sends no `anthropic-workspace-id` header, since the workspace is named in the path.